**Design note: a hill-climb that runs on a CI runner**

A team wants its eval hill-climb to run as a CI job. A hill-climb, the loop behind `/claude-api hillclimb`, improves a Claude-powered app by running a fixed eval, changing the codebase and running the eval again. On CI nobody watches the job, and the machine is discarded afterward. The design has to handle both conditions.

*Persistence.* Each round writes its results to a `vN/` directory. A CI runner is ephemeral, as is a remote session, so the job also copies every round's `vN/` to storage that outlives the machine.

*What goes in `vN/`.* Every number that anyone will report belongs there. Suppose an engineer wrote held-out cases privately and the job scores them as well. Those cases and their raw results go into the recorded `vN/` layout. A figure that appears only in the run log does not satisfy the rule.

*Timing.* The job reports a round's score only after all cases have landed. With part of the batch outstanding, an apparent gain can turn into a loss, or the reverse. If a status message has to go out mid-run, the score carries an `N/total` flag.

*The record without a chat.* A headless run still needs a per-round record, so after every round the job writes the current status table at the top of `narrative.md`, on disk.

*Reading it later.* Someone who has the full report viewer finds that file rendered in the NARRATIVE panel. Anyone else opens `narrative.md` directly. Because the file is kept current, a person or a resumed session can take in the state of play on one screen.